Subtly wrong answers can start coming from an analytics agent when the things it depends on have moved on without it. Schemas, business definitions and data sources are in constant change, and both data assets and the agent's knowledge fall out of date as a result. Anthropic's name for this failure mode is "data staleness", a term it uses in its June 2026 article "How Anthropic enables self-service data analytics with Claude".